Paging through every Amazon S3 bucket that an organization has as customer-owned storage for the Enterprise Frontier Safeguards beta means taking `next_page` from one response and passing it as `?page=` on the following request. A page holds 20 buckets unless `?limit=` is set, and 1,000 is the maximum. Ordering is newest first. The Admin API endpoint that does this is `GET /v1/organizations/external_storage`.

```
GET /v1/organizations/external_storage?page=<next_page value>
```